**Pre-merge checklist for code that consumes the Go streaming tool runner (beta)**

This list applies to Go programs that call the Claude API through the SDK's beta streaming tool runner, the object returned by `client.Beta.Messages.NewToolRunnerStreaming`. The reference loop is:

```go
for events, err := range runner.AllStreaming(ctx) {
    if err != nil { log.Fatal(err) }
    for event, err := range events {
        if err != nil { log.Fatal(err) }
        fmt.Print(event.Delta.Text)
    }
}
message := runner.LastMessage()
```

- **Two loops are present.** `runner.AllStreaming(ctx)` yields a value, `events`, that is itself ranged over. Individual events appear only in the inner loop.
- **Each loop tests its own `err`.** The outer range and the inner range both supply an error, so the code has two checks.
- **Text output needs no guard.** A condition around `fmt.Print(event.Delta.Text)` is unnecessary. The field has content only when the event is a text delta, meaning an incremental piece of text, and is empty otherwise.
- **The last message is read at the end.** `runner.LastMessage()` is called once the `AllStreaming` loop has completed.
- **`EagerInputStreaming` is declared through `params.Tools`.** In this check, `params` is the `BetaMessageNewParams` given to the runner. A tool that should have this field also needs a `BetaToolParam` in `params.Tools` that sets it and repeats the tool's `Name()`, `Description()` and `InputSchema()`.
- **The handler of such a tool inspects what it receives.** Input isn't validated against the schema by the runner, so the function that executes the tool contains its own check.